**Cleaning up helpers that outlive their coordinator**

A data engineer named Priya notices that when her coordinating agent hits an error, or finishes without dismissing its workers, those workers stay alive in her notebook's event loop.

The Claude Cookbook recipe "Async multi-agent orchestration" (June 2026) guards against this in its async subagents pattern, written for the Anthropic Python SDK and `asyncio`. Its `run_spawn_lead` function keeps spawned helpers in a `helpers` dictionary of `asyncio.Task` objects and wraps the run of the lead (the coordinating agent) in `try`/`finally`:

```python
try:
    return await run_agent(hub, "lead", ...)
finally:
    for t in helpers.values():
        t.cancel()
    await asyncio.gather(*helpers.values(), return_exceptions=True)
```

The `finally` block cancels every helper task still tracked and then awaits them all. Helpers that the lead already dismissed with the `kill_subagents` tool were popped from the dictionary, so they are not among them. Priya's cleanup no longer depends on the lead dismissing everyone.